A developer whose response shape is already defined as a Pydantic class, say `Order`, has two routes to structured output on the beta Messages methods of the `anthropic` Python SDK 1.x. One converts the class with `Order.model_json_schema()` and places the dict in `output_config` on `client.beta.messages.create()`. The other hands over the class itself, and it is usually preferable. That second route is the `parse()` helper, where `output_format` takes the class name.

```python
client.beta.messages.parse(..., output_format=Order)
```